# Why a Claude Managed Agents web tool comes back empty-handed

In Claude Managed Agents, `web_fetch` retrieves a page and `web_search` returns search results. Two separate rules announced on October 7, 2026 can block them, and the error result that the agent receives shows which one applied.

**What does `url_not_allowed` point to?**
Check the environment's networking. A cloud environment set to `limited` networking applies its `allowed_hosts` list to both web tools. When the URL's host matches no entry, `web_fetch` hands the agent this error result.

**Why does `web_search` return so little?**
Under `limited` networking it omits results from hosts that `allowed_hosts` does not match. If the list is empty, neither tool delivers a page or a search result. Environments with `unrestricted` networking, and self-hosted environments, do not limit these tools.

**Do `allow_package_managers` or `allow_mcp_servers` help?**
No. Those settings contribute no hosts for `web_search` or `web_fetch`. Add the host to `allowed_hosts`, and be aware that doing so opens it to the sandbox as well.

**What does `url_not_in_prior_context` mean?**
The URL has not yet appeared in the session in a place that counts. To lower the risk of data exfiltration, `web_fetch` fetches only URLs already seen, for example in the text of a user message, in a `web_search` result, or in a page that `web_fetch` returned earlier.

**The URL is in the system prompt. Why is it refused?**
The agent's system prompt does not count. Neither does Claude's own output, an attached document, or the output of a tool such as `bash`, `read`, or an MCP tool. Put the URL in the text of a `user.message` event, and the agent can then fetch it, provided the host is also allowed.